Sunniva's web-research agent on the Claude API already drops old page fetches automatically, but she wants to tune the behavior. It should start sooner, and it should leave more of the recent results in place.

She is using tool clearing (`clear_tool_uses_20250919`, beta header `context-management-2025-06-27`), which replaces old tool results with short placeholders once a server-side token threshold is crossed. It has five configurable options:

- `trigger`, the token threshold, with a default of 100K tokens
- `keep`, with a default of 3 tool uses
- `clear_at_least`
- `exclude_tools`
- `clear_tool_inputs`

Lowering `trigger` below 100K makes clearing start earlier, and raising `keep` above 3 retains more tool uses. Sunniva should test each configuration against her own workload's tool-use pattern, since that pattern determines what a given setting removes.